A timeout while stopping the Helm install of a Claude Enterprise MCP tunnel stack is a cue to check for a stuck pod. Run `kubectl -n mcp-tunnel get pods` first, and only then rerun the stop sequence:

```bash
kubectl -n mcp-tunnel scale deployment/mcp-tunnel --replicas=0
kubectl -n mcp-tunnel wait --for=delete pod --timeout=330s \
  -l app.kubernetes.io/instance=mcp-tunnel,app.kubernetes.io/component=gateway &&
  helm uninstall mcp-tunnel -n mcp-tunnel
```

The deployment drops to zero replicas, the wait watches for the gateway pods to disappear, and the `&&` holds back the last command, `helm uninstall`, until they do.